**Q: Surely `stop_details.type` is just a mirror of `stop_reason.type` in Claude Managed Agents? I'd like to delete one of the two checks as redundant.**

Keep both checks. The two fields aren't guaranteed to agree on a refusal in Claude Managed Agents, and either of them can be the sole indicator that a turn was refused. Delete the `stop_details.type` check, and you miss turns where only `stop_details` carries `refusal`. Delete the `stop_reason.type` check, and you miss the opposite case, where `stop_reason` alone says `refusal`. In both situations your code would treat a refused turn as a normal one. The rule is an "or": the turn was refused when `stop_reason.type` or `stop_details.type` is `refusal`. An "and" between the two conditions has the same flaw, since it requires both signs to be present.